**Priority Tier commitments in analytics data**

Priority Tier requests served under a commitment appear on the usage endpoint of Claude Platform's beta Usage and Cost Analytics API with `service_tier: "priority"`. On the cost endpoint they add zero token cost to `amount` and `list_amount`, since the commitment covers them. The commitment fee itself is billed separately and is absent from this data. Two charges still apply: web search on those requests is billed at the standard rate, and requests beyond the committed capacity are served and priced at the standard tier.